**PHPDoc improvements under SemVer**

PHPDoc type definitions in the Anthropic PHP SDK are non-runtime: they describe types but are not part of what executes. The package follows SemVer (semantic versioning) conventions and states one classification explicitly, which is that improvements to these definitions are considered non-breaking changes. A release may therefore improve them without being counted as breaking.